Which error value should a subtitle-editing service send back when someone joining through its Claude connector doesn't finish? The developer has three failure branches and a blank in each.

Two values cover them in connector sign-up, which belongs to signing in with Claude, a beta service. Your sign-in request is the one that your authorization server sends to `auth.claude.com` to identify the person. Your permission screen is the page where they allow a client such as Claude.

| What happened | Redirect with |
| --- | --- |
| The person declines on your permission screen | `error=access_denied` |
| Your sign-in request returns `access_denied`, then the person cancels on your login page | `error=access_denied` |
| Your sign-in request fails another way and still fails on retry | `error=server_error` |

Each redirect uses the `redirect_uri` and `state` from Claude's request to your server. If that request was saved over 30 minutes ago, skip the redirect, because Claude refuses it.